# Errata for a team wiki page about calling Claude

Four statements on our "Using Claude" wiki page were wrong. Each one is quoted below with its correction.

**1. "Install the CLI and pass `--max_tokens`."** The flag of `ant`, the Claude Platform CLI, is spelled with a hyphen. The underscore form, `max_tokens`, belongs to the raw JSON request.

```bash
curl -fsSL https://platform.claude.com/install/ant.sh | sh

ant messages create \
  --model claude-opus-5-6 \
  --max-tokens 1024 \
  --message '{role: user, content: "Hello, Claude"}'
```

**2. "The Messages API can only be reached through an SDK."** A plain cURL request works. In this one, `ant` prints the bearer token, and the body asks Claude Opus 5.6 for at most 1024 tokens.

```bash
curl https://api.anthropic.com/v1/messages \
  -H "Authorization: Bearer $(ant auth print-credentials --access-token)" \
  -H "anthropic-version: 2026-10-21" \
  -H "content-type: application/json" \
  -d '{
    "model": "claude-opus-5-6",
    "max_tokens": 1024,
    "messages": [{"role": "user", "content": "Hello, Claude"}]
  }'
```

**3. "Claude Platform on AWS is another name for Amazon Bedrock."** These are two separate offerings for teams that want to keep their AWS account and billing. AWS operates Amazon Bedrock, inside the AWS security boundary. Anthropic operates Claude Platform on AWS, and its billing goes through AWS Marketplace.

**4. "Claude Platform has no feature for a fixed response format."** It has structured outputs. The developer supplies a JSON schema, and Claude's response follows that schema, which suits any program that needs a fixed, machine-readable shape.